**Annotated timeline: one discovery, three requests**

This timeline follows a warehouse assistant on the Claude API, running `claude-sonnet-5-5` with the tool search tool. Tool search lets Claude look through a catalog of deferred tools (those marked `defer_loading: true`) and load only the ones it needs.

**Request 1.** The user asks how many pallets are in bay 4. The `tools` array holds `tool_search_tool_regex` and forty deferred definitions. The response contains a `server_tool_use` block with an ID starting `srvtoolu_`, a `tool_search_tool_result` block whose `tool_reference` points to `count_pallets`, and a `tool_use` block calling that tool. The `count_pallets` definition includes tool use examples in `input_examples`, and the API expanded those together with the definition at the moment of discovery.

**Request 2.** The application runs `count_pallets` and builds the follow-up from three parts:

- The assistant's content goes back exactly as received, with both search blocks in place.
- A user message carries one `tool_result`, addressed to the `toolu_...` ID of the `count_pallets` call. The `srvtoolu_...` ID gets no reply. The search already ran on Anthropic's servers, and a `tool_result` for that ID makes the API reject the request.
- The `tools` array is identical to request 1: the search tool and all forty deferred definitions, including the thirty-nine that went unused.

**Request 3.** The user asks about bay 9. No new search is required, because the API expands `tool_reference` blocks throughout the conversation history. The reference stored from the first response still makes `count_pallets` available, so Claude can call it directly. The application again sends the unchanged history and the same `tools` array.